The `input_examples` array in the Claude API tool definition below holds two sample calls to a `get_weather` tool. The first supplies both `location` and the optional `unit`. The second gives only `location`, the one parameter that the schema lists under `required`. Together they show Claude a call with the optional parameter and a call without it.

```json
{
  "name": "get_weather",
  "description": "Get the current weather for a location",
  "input_schema": {
    "type": "object",
    "properties": {"location": {"type": "string"}, "unit": {"type": "string", "enum": ["celsius", "fahrenheit"]}},
    "required": ["location"]
  },
  "input_examples": [{"location": "San Francisco, CA", "unit": "fahrenheit"}, {"location": "New York, NY"}]
}
```